Amara is a product manager writing up a feature change. She needs to know what really happens after a customer presses a button, and she has been interrupting engineers to find out.

Claude Code can answer product questions from the codebase. The Claude Code prompt library gives an example in which she states her role:

```text
I am a PM. walk me through what happens when a user clicks Export to PDF, from the UI down to the result
```

An engineer on her team has a related problem: he inherited a file he doesn't understand and would rather see a picture than read paragraphs in a terminal. He can ask for the explanation as a web page:

```text
explain what src/scheduler/queue.ts does and how data flows through it. write it up as an HTML page with a diagram, then open it in my browser
```

Both replace the button and file names with their own.